# Monitoring spec: a quota dashboard for the Claude Tag API

**Goal.** Show how much request capacity an organization has left on the Claude Tag API (beta, limited to Claude Enterprise organizations).

**Panels.** Draw two, one per budget. A budget permits a burst of requests and then refills steadily.

- The read panel covers every `GET`: a burst of 120, then 2 per second.
- The change panel covers every `POST` and `DELETE`: a burst of 60, then 1 per second.

**Grouping.** Aggregate by organization. All of its keys spend from the same two budgets, so a per-key panel would suggest capacity that does not exist. Keep these panels apart from other Admin API charts, whose limits are separate.

**Data to record.** From each response, log `anthropic-ratelimit-requests-limit`, `anthropic-ratelimit-requests-remaining` and `anthropic-ratelimit-requests-reset`, tagged with the HTTP method so the sample lands in the right panel. The headers describe the budget the request was checked against, and they accompany a response of any status once that check has happened. Collect them from failures as well as successes.

**Missing data.** Record absent headers as "no sample", never as zero remaining. The API omits all three when it refuses a request before the budget check:

- The key, scope or headers are wrong.
- The organization doesn't have the API, so each request returns `404`.
- The organization isn't enabled for changes or has a restricted compliance configuration, so it receives an access error.

**Throttling counter.** Count `429 Too Many Requests` responses separately. Going over either budget produces one, and a request to set up a channel can also get one from Slack's own rate limits, which neither panel tracks. Log `retry-after` with each: it is the number of seconds a client waits before resending, whatever the cause.